# Code review: action-dependent fields in Compliance API activities

This Python function summarizes parsed activities from the `data` array of `GET /v1/compliance/activities`:

```python
def summarize(a):
    if a.get("type") == "claude_project_tag_key_updated":
        return {
            "list_only": a.get("allowed_values_type") == "list",
            "allowed": bool(a.get("allow_on_chats_and_sessions")),
            "required": bool(a.get("require_on_chats_and_sessions")),
            "prompts": bool(a.get("prompt_on_new_projects")),
        }
    if a.get("type") == "claude_security_finding_updated":
        return {"reason": a["resolution_reason"]}
```

**Null becomes false.** A tag key is a label category for Claude projects, and this activity reports one change to it. `allow_on_chats_and_sessions` (true when people can now put the key on chats and sessions) is null unless `action` is "allow_on_chats_and_sessions_updated". `require_on_chats_and_sessions` (true when an admin now requires the key there) is null unless `action` is "require_on_chats_and_sessions_updated". Wrapping them in `bool()` reports unrelated settings as off.

**`list_only` has the same flaw.** Only the action "allowed_values_changed" carries `allowed_values_type`, as "list" (values must come from the key's list), "any" (they need not) or "unspecified".

**One field belongs to two actions.** `prompt_on_new_projects`, true when project creators are now asked for a value, is present for "prompt_on_new_projects_updated" and also for "unarchived".

**The reason is optional.** For a Claude Security finding, `resolution_reason` is set only on "resolved", as "fixed", "false_positive", "duplicate", "accepted_risk" or "other". Direct indexing can raise `KeyError`.

The revision branches on `action`:

```python
FIELD = {
    "allowed_values_changed": "allowed_values_type",
    "allow_on_chats_and_sessions_updated": "allow_on_chats_and_sessions",
    "require_on_chats_and_sessions_updated": "require_on_chats_and_sessions",
    "prompt_on_new_projects_updated": "prompt_on_new_projects",
    "unarchived": "prompt_on_new_projects",
}

def summarize(a):
    if a.get("type") == "claude_project_tag_key_updated":
        field = FIELD.get(a["action"])
        return {field: a.get(field)} if field else {}
    if a.get("type") == "claude_security_finding_updated":
        if a["action"] == "resolved":
            return {"reason": a.get("resolution_reason")}
    return {}
```